After twenty minutes of clicking through the Claude Console, a developer at a veterinary booking service still has not found where to give her existing agent an AWS role. She wants it to draft appointment reminders every evening without being started by hand.

No such setting exists there. On Claude Platform on AWS, a scheduled deployment (a beta feature of Claude Managed Agents that starts sessions on a cron schedule) runs as the IAM role named in the agent's `execution_identity`. That role can be set only when the agent is created, and it cannot be set in the Claude Console. Her agent has no role, so she creates another agent with `execution_identity` set to `{"type": "aws_role", "role_arn": "arn:aws:iam::123456789012:role/example-role"}`, using her own role ARN, and uses the new agent in the deployment. A deployment for the old agent returns a 400 error.